**I copied `300` from our Python worker's idle setting into the TypeScript one for five minutes. Right?**

Not quite, because the value is written differently in each SDK. For `EnvironmentWorker` in self-hosted Managed Agents (beta), the idle limit is how long the worker waits on an idle session before finishing with it, 60 seconds by default.

| SDK | Option | Five minutes | No limit |
| --- | --- | --- | --- |
| Python | `max_idle` | `300` | `None` |
| TypeScript | `maxIdleMs` | `300_000` | `0` |
| Go | `MaxIdle` | `anthropic.Ptr(5 * time.Minute)` | `new(time.Duration)` |

So your TypeScript worker needs `300_000`. On the `ant` CLI worker, the equivalent is the `--max-idle` flag. In every case, time that a session spends idle with a `requires_action` stop reason is not counted toward the limit.